Renters extend their bookings by messaging a car hire company's assistant, which runs on the Claude API. The developer is writing the piece of code that sits between Claude's request and the reservations system, and wants to know what that piece must do besides forwarding the call.

Two of Anthropic's practices for effective tool use apply at the point where the application runs a tool, meaning a function Claude has called. First, always validate inputs before execution. Second, handle errors gracefully and return informative error messages so Claude can adapt. A Python handler of the company's own can do both:

```python
def run_extend_rental(inputs):
    days = inputs.get("extra_days")
    if not isinstance(days, int) or days < 1:
        return "extra_days must be a whole number, 1 or more."
    try:
        return extend_rental(inputs.get("booking_id"), days)
    except CarUnavailable as err:
        return f"Extension failed: {err}"
```

Bad inputs never reach the reservations system, and these failures go back to Claude as readable explanations.